`CLAUDE_CODE_DISABLE_MCP_TASK_BACKGROUND`, an environment variable in Claude Code v2.1.304 or later, makes Claude wait for the result of an MCP (Model Context Protocol) task in an interactive terminal session when its value is `1`.

```bash
export CLAUDE_CODE_DISABLE_MCP_TASK_BACKGROUND=1
claude
```

The wait has a limit. As long as automatic backgrounding is on, that feature still moves the call to the background, by default after two minutes.